To get a life sciences research skill such as Binder Gauntlet into Claude Code, a user runs an install command of the form `/plugin install <skill>@life-sciences`. The same form covers `clinical-trial-protocol@life-sciences` and `scientific-problem-selection@life-sciences`. Before installing, the user adds the marketplace that holds these skills:

```bash
/plugin marketplace add anthropics/life-sciences
/plugin install binder-gauntlet@life-sciences
```

The marketplace added by the first line is the Life Sciences Marketplace for Claude Code.